Hiro, an identity administrator at a shipping company, wants each regional office's Claude for M365 add-in to receive its own `otlp_endpoint` value, a key that Anthropic's Microsoft Entra application does not pass.

His company already uses its own Entra app registration through `graph_client_id`, so he chooses which keys the add-in receives. He configures each one on that application as a directory extension attribute with an optional ID token claim. The claim reaches the add-in as `extn.<key>`, in this case `extn.otlp_endpoint`. The manifest still needs `entra_sso=1`.

When a colleague asks to deliver `access_policies` the same way, Hiro checks the length first. An attribute value holds at most 256 characters, and most `access_policies` values are longer, so those go through the manifest or a bootstrap endpoint, the service that returns per-user configuration. He also leaves out any key whose value holds a credential.